A systems administrator at a large university exports Claude costs per staff member and notices that the file contains only the biggest spenders. Many people he knows to be active are missing.

He fetched only the first page. The legacy Get Per-User Cost endpoint, `GET /v1/organizations/analytics/user_cost_report` (Claude Enterprise plan, `read:analytics` API key), ranks users by spend and paginates. When `has_more` is true, he passes the opaque cursor from `next_page` as the `page` parameter and leaves every other parameter unchanged. With the cursor stored in `NEXT_PAGE`:

```bash
curl -G https://api.anthropic.com/v1/organizations/analytics/user_cost_report \
    -H 'anthropic-version: 2026-10-21' \
    -H "Authorization: Bearer $ANTHROPIC_API_KEY" \
    -d 'starting_at=2026-09-01T00:00:00Z' \
    -d "page=$NEXT_PAGE"
```

He repeats this until `has_more` is false, at which point `next_page` is null. A cursor can expire after a data refresh, which returns HTTP 410 and means restarting from the first page. New integrations should use `GET /v1/organizations/analytics/cost`.